**My agency is adopting Claude for Government. Do I sign up at claude.ai like everyone else?**

No, you don't need to create an account. Access to Claude for Government is set up by your agency's administrators, so the usual registration steps at claude.ai don't apply to you. Claude for Government is the product through which an agency sets up and manages Claude, and it includes administration of tenants, organizations, seats, and credits. Since the administrators are the ones who arrange access, they are the people to ask if you don't have it yet.